# Code review: patient details in a structured outputs schema

**Context:** A clinic's HIPAA-enabled organization calls the Claude API under a Business Associate Agreement (BAA). This change builds a JSON schema per patient for structured outputs, the feature that constrains Claude's response to a schema.

Submitted schema:

```json
{
  "type": "object",
  "properties": {
    "patient_name": { "type": "string", "const": "Maria Okafor" },
    "okafor_diagnosis": { "type": "string" }
  }
}
```

**Blocking: the schema contains PHI.** Protected health information (PHI) includes any individually identifiable health information. Here the patient's name appears as a `const` value and again inside the property name `okafor_diagnosis`.

For structured outputs, and equally for tools that set `strict: true`, the Claude API compiles the JSON schema into a grammar and caches that grammar apart from message content. The cached schema does not get the PHI protections that prompts and responses get. For that reason PHI must stay out of schema definitions, and the restriction applies to property names, `enum` values, `const` values, and `pattern` regular expressions. Turning the `const` into a one-item `enum`, or into a `pattern` that matches the name, would leave the problem in place.

Suggested schema, identical for every patient:

```json
{
  "type": "object",
  "properties": {
    "patient_name": { "type": "string" },
    "diagnosis": { "type": "string" }
  }
}
```

Send the patient's name and notes in the prompt. Patient-specific information belongs only in message content, where HIPAA safeguards protect it, and message content includes Claude's response as well as the prompt.

**Non-blocking:** in Claude API usage, PHI also typically shows up in attached images and PDFs, and in file names or metadata associated with message content. Keep those in mind when listing where this service handles PHI.